After dropping a former contractor's key from a podcast network's show-notes agent, the developer inherits a vague task: "deal with our own keys too." What counts as done?

For a `limited` cloud sandbox in Claude Managed Agents (beta), this follow-up cleanup has two parts. It concerns keys from the session's organization (the one running the session) and from trusted organizations (others whose credentials you've allowed in your sandboxes).

**Move the remaining Claude API calls out.** Results needed during the session come from a narrow custom tool that your application runs and whose input it checks. Self-hosted workers run on your own infrastructure. Work passed between agents can use multiagent orchestration, if the agents can run in the session's organization and safely share one sandbox, its files, and its vault credentials. Everything else runs from your machine, CI, or servers.

**Remove the keys**, including any stored in a vault.